**What `tool_runner` has already recorded when its budget runs out**

`client.beta.messages.tool_runner` in the Anthropic Python SDK stops after `max_iterations`. At that point it has already added the final assistant message and the matching tool results to its transcript. Adding `final.content` a second time would duplicate those tool calls, and the Claude API would reject the transcript. The Claude Cookbook zoom-tool recipe guards against this by checking the role of the last message before appending:

```python
snapshot = {}
runner.set_messages_params(lambda params, _out=snapshot: (_out.update(params), params)[1])
transcript = list(snapshot["messages"])
if not (transcript and transcript[-1]["role"] == "user"):
    transcript.append({"role": "assistant", "content": final.content})
```